An operations lead at a small architecture studio has been asked by colleagues whether they can link their calendars to Claude. Before answering, he wants an exact inventory of the actions involved, including whether anything can remove an appointment.

The Google Calendar listing in the Claude marketplace spells this out under the heading "Tools", meaning the named operations that the connection provides to Claude. There are nine:

- `create_event`
- `delete_event`
- `get_event`
- `list_calendars`
- `list_events`
- `respond_to_event`
- `search_events`
- `suggest_time`
- `update_event`

His question about removal is answered by `delete_event`, which appears alongside `create_event` and `update_event`. The set also includes `respond_to_event` and `suggest_time`, plus two listing tools, one for calendars and one for events. He can check the nine names himself at claude.com/marketplace/plugins/google-calendar.